**Effort: availability and eligibility**

The `effort` parameter on Claude Platform, which controls how many tokens Claude spends on a response, is offered on select models and not on every Claude model. The feature is eligible for zero data retention, with restrictions applying to Covered Models. It is also eligible for HIPAA readiness. Its status on the Claude API is stable.